"This loop is cheap; a wrong brand on every future page is not." That reasoning explains why Anthropic's Small Business plugin shows a candidate brand before storing it and re-previews after changes like "less cream." In place of a color swatch, the owner sees an HTML artifact sample page in the house style (`shared/artifact-style.md`) containing a title, a short table, a status pill and one stat tile, followed by the single question "Match?" This preview is Step 3 of the brand-style skill.